**Using the Research Desk solutions folder**

The solutions folder of The Research Desk, a Claude Managed Agents workshop in Anthropic's anthropics/cwc-workshops repository, gives a participant two ways past a `TODO(workshop-N)` stub, which is a numbered piece of code left unwritten. The participant can compare the stub with the matching finished file, or copy that file over the one in the app. The copies in the folder are excluded from the app's build. They serve as reference material, and the server does not run them.